Internal tools at a mining company conventionally run on port 8443 with certificates issued by the in-house authority. A platform engineer plans to deploy the service that approves or rejects staff Claude requests the same way.

That convention won't work for an Inference hooks endpoint. Inference hooks, limited to Claude Enterprise organizations, have Anthropic call your AI security server over HTTPS for a verdict, so Anthropic must be able to reach it. Three requirements apply:

- The URL is `https://` on port 443.
- The host is publicly routable. Private, loopback, and carrier-grade NAT ranges are refused at connect time.
- The certificate validates against the public CA trust store.

One arrangement is to keep the process on its usual port and place a TLS-terminating reverse proxy in front, on a public host the company controls, serving port 443 with a publicly trusted certificate.